**`ANTHROPIC_AWS_BASE_URL` in Claude Code**

`ANTHROPIC_AWS_BASE_URL` overrides the endpoint URL that Claude Code uses for Claude Platform on AWS. It is meant for custom regions and for routing requests through an LLM gateway. Claude Code resolves the region in the default URL with the same precedence that it uses on Amazon Bedrock. When the variable is not set, the endpoint is:

```
https://aws-external-anthropic.{region}.api.aws
```